**Troubleshooting: untrusted or missing certificates after an Argo CD sync of the MCP tunnel stack with your own CA**

This entry covers the Claude Enterprise MCP tunnel stack on Argo CD when you provide the CA. The setup component is the part of the stack that stores the certificates in a Secret carrying the Application's name.

**The tunnel doesn't trust the pods' certificate after a sync.** Check whether the CA's Secret or `tunnel.domain` was edited, and whether `setup.skip` was `true` at the time. A full sync runs the component unless that value is `true` or you use your own server certificate. Because the component cannot validate your CA or domain against the tunnel, a run following such an edit can hand running pods an untrusted certificate. To guard against this, set `setup.skip: true` in the chart values once the first sync is done, then sync again.

**The Secret that the component created is gone.** With `setup.skip` at `true`, syncs don't run the component. Set `setup.skip: false`, run a single full sync, and restore `true`.

**Other cases for that one-time sync.** The same sequence is needed in three more situations:

- You adopt a new CA, at the sync that replaces it.
- You move to a new cluster.
- The tunnel ID or domain is new, at the sync that corrects a wrong MCP tunnel domain or ID.

**The CA's own Secret vanished.** See whether it was declared among the Application's manifests. A prune or cascading delete can remove it from there, so keep it outside them.